**I'm new to this, so bear with me. I saw that the Bloodwork plugin for Claude has something for my personal lab reports. Am I right that it can tell me what my lab marked as too high or too low?**

You're right. The part you have in mind is the `bloodwork-own-results` skill, one of two skills in the Bloodwork plugin in the Claude marketplace. It reads your own blood test results in Bloodwork, and what the lab flagged high or low is one of the things it covers. It also reads your reports and can follow one marker (a single item that the test measures) over time. According to its description, the skill is meant for use when a person asks about their own blood tests.